Museums buy a tool that drafts audio-guide scripts, and the vendor runs Claude on Microsoft Foundry. Right now every museum's requests look alike, so a safety enforcement action triggered by one museum could fall on the vendor's whole organization.

User profiles address this. The vendor registers each museum once, gets a `uprof_` ID back, and sends it as the `anthropic-user-profile-id` header on every request for that museum. On Foundry, two conditions decide whether this is available.

First, attribution by user profile ID applies only to deployments hosted on Anthropic, so the developer checks how the deployment is hosted before writing code. Second, Foundry has no `/v1/user_profiles` endpoints. The profiles are created in a Claude API organization, and the organization that holds the Foundry resource must be linked to that Claude API organization before the first ID is sent.